**Error reports and page host names in a Claude Code session under console settings**

No error reports leave a Claude Code terminal session that runs under Enterprise Admin Console settings. Host names of web pages do leave it: for every page, the session transmits the host name to `api.anthropic.com`. That transmission is the WebFetch domain check. An admin who wants sessions to stop sending those host names turns on **Skip WebFetch domain check**.